Yuki supports developers who use the Claude apps gateway with Okta. Signing in works, but she notices that when sessions are renewed, Okta's response has no id_token, the token that states who the user is.

Without an id_token, every refresh depends on the identity provider's userinfo endpoint accepting the refreshed access token. Okta documents that its refresh grant returns an id_token only if asked for `openid` again, and the gateway omits `scope` from refresh requests by default. Setting `scope_on_refresh` to `true` in the `oidc` block of `gateway.yaml` makes the gateway send `scope`, with the same list as the sign-in request, when it exchanges a refresh token:

```yaml
oidc:
  scope_on_refresh: true
```

The default is `false`, and most providers return an id_token on every refresh and do not need it. It requires Claude Code v2.1.260 or later on the gateway server.